Of the ways to authenticate the Anthropic CLI (`ant`), one involves no browser and no stored profile: a static Claude API key placed in the environment. The CLI reads that key from a variable called `ANTHROPIC_API_KEY`. To stop using the key, unset the variable. Blanking it doesn't work, since an empty `ANTHROPIC_API_KEY=""` keeps its place in the credential order and `ant` then authenticates with an empty key.